**Q: I assumed that when I connect our issue tracker to Claude Tag, Claude borrows my admin login, so everything it does shows up as me. Is that right?**

No. Claude Tag, which is Claude working in your team's Slack channels on Team and Enterprise plans, uses agent identity: Claude gets its own accounts in the services it connects to. That affects both access and audit logs. After connecting a tool with Claude's own account, test it in a new Slack thread:

```text
@Claude pull the five most recent issues from our issue tracker and post them here
```

The request should appear in the tracker's audit log under Claude's account. Members' own connectors, called personal connectors, are a separate case with their own tab under **Claude's access**. The "How agent identity works" page explains why Claude gets its own accounts.